**Is `x-team` the same header as `X-Team` as far as the Python Claude client is concerned?**

In the `anthropic` Python SDK 1.x, yes. Header names are compared without regard to casing when the SDK merges its four header sources: `default_headers`, `extra_headers`, `with_options(default_headers=...)` and the `ANTHROPIC_CUSTOM_HEADERS` variable. This affects two operations. A later entry replaces an earlier header with the same name, so a later `x-team` takes the place of an earlier `X-Team`. And `omit`, which removes a header, matches the same way, so omitting `x-team` also drops a header that was set as `X-Team`. The one pattern to revisit is code that relied on both spellings going out as separate lines, which should send one comma-joined value instead.